**`/diff` in Claude Code fullscreen rendering**

`/diff` is a Claude Code command that, in fullscreen rendering, opens a diff panel beside the conversation. The panel lets you watch changes accumulate while Claude works. Fullscreen rendering is a research-preview display mode of the Claude Code CLI that draws on the terminal's alternate screen buffer; you can switch into it by running `/tui fullscreen` in a conversation.